`top_k`, `top_p` and `temperature` were removed as sampling parameters in version 1.x of the `anthropic` Python SDK. They can reach an SDK call in two shapes, and a search during an upgrade from 0.x has to catch both:

```python
temperature=0.2                  # keyword argument
params = {"temperature": 0.2}    # quoted dict key
```

A match counts only when it feeds an Anthropic SDK call. The same names used for anything else stay in place.